Very high retention numbers and daily returning users answered an early worry at one AI coding company, namely that its product would be sampled as a novelty or demo. Some people went further and gave up the IDEs (Integrated Development Environments) they had been using in order to switch over full-time, a move the company had not expected so soon. These observations come from Windsurf, as recorded in Anthropic's case study on its use of Claude.